**`agentpolicy ingest-ocsf`**

`agentpolicy ingest-ocsf` is a command in the openshell-policy reference (anthropics/claude-quickstarts) that stores OCSF JSON files written by an NVIDIA OpenShell sandbox supervisor, in the same way that the stream collector stores its records. The files match `/var/log/openshell-ocsf.*.log` and are written with `ocsf_json_enabled`. Records are deduplicated by `metadata.uid`. Under the docker driver of OpenShell 0.1.2 the supervisor does not write these files, so there the evidence comes from the collector, `agentpolicy collect-audit`.